**Class methods as tools on `BetaAbstractComputerToolset20260801`**

Class methods are how a TypeScript driver declares its tools when it extends `BetaAbstractComputerToolset20260801`, the beta computer use class in Anthropic's SDK. Each tool, such as `left_click` or `screenshot`, gets one method that takes a call context and a typed input. Arrow-function fields should not be used in their place. In this example, `this.display` is the wrapper you wrote around the desktop.

```typescript
protected override async left_click(
  ctx: BetaToolsetCallContext,
  input: BetaComputerLeftClickInput
): Promise<void> {
  await this.display.click(input.coordinate, input.text);
}
```